A volunteer developer at a community radio station has working curl calls for Claude usage but no idea how to turn them into a spending alarm or a file the treasurer can open. Worked implementations already exist.

The Claude Cookbook, at platform.claude.com/cookbook, has detailed implementations of common tasks for the Usage and Cost API. Budget monitoring sets up alerts for spending thresholds, and CSV export generates reports for finance teams, which covers both of the station's needs. Three more are available for later: daily usage reports that track token consumption trends, cost attribution that allocates expenses by workspace for chargebacks, and cache efficiency, which measures and optimizes prompt caching.

The Usage and Cost API is a legacy API for Claude Console organizations and requires Admin API credentials. For a new integration, the Usage and Cost Analytics API (beta) is the recommended option.